Setting the `ANTHROPIC_API_KEY` variable is not enough for every cURL example in the Claude Platform documentation. Some of them get their bearer value from a command, sending `Authorization: Bearer $(ant auth print-credentials --access-token)`, and these are the samples written for CLI sign-in. Edit the header to read `Authorization: Bearer $ANTHROPIC_API_KEY` so that the request carries your Developer API key. With an organization-scoped key, Claude API requests additionally need the `anthropic-workspace-id` header.